# Questions and answers: showing Claude's progress in a Ruby app

These questions concern `thinking.display` in the Claude Messages API, the field that sets what text thinking blocks hold. There are two kinds of thinking block to consider: reasoning blocks and progress update blocks.

**Why does my status panel mix progress updates with reasoning?**
You are probably using `"summarized"`. Under that value both kinds of block contain summary text, and nothing tells one from the other. It does work without a beta header.

**How can I get text for progress updates only?**
Use `"updates"` with the `thinking-display-updates-2026-08-18` beta header. Progress update blocks keep their summary text, and reasoning blocks come back empty.

**Can I show titles instead of summaries?**
Yes. The `"titles"` value needs its own beta header, `thinking-display-titles-2026-12-01`. A progress update block has at most one title. A reasoning block has zero or more thinking titles if you stream, so the panel must cope with a block that has none.

**How is the field written in Ruby?**
That depends on how you build the object. In a plain hash the key is `display:`:

```ruby
thinking = { type: "adaptive", display: "titles" }
```

With the typed Ruby class, the same field is named `display_`.

**Which value fits which panel?**

| Panel | Value | Reasoning blocks | Progress update blocks |
| --- | --- | --- | --- |
| Single feed of summaries | `"summarized"` | Summary text | Summary text |
| Status messages only | `"updates"` (beta) | Empty | Summary text |
| Titles | `"titles"` (beta) | Zero or more titles, if streamed | No more than one title |